**`federation_issuer_id` path parameter**

`federation_issuer_id` is the string path parameter of the Claude API's Get Federation Issuer endpoint. It holds the ID of the federation issuer, a registered external OIDC identity provider, that should be retrieved. These IDs have the form `fdis_...`, for example `fdis_01SDCCSbTxrXDpWc1phhtcfK`:

```
GET /v1/organizations/federation_issuers/fdis_01SDCCSbTxrXDpWc1phhtcfK
```

The request must carry an OAuth access token with the `org:admin` scope; Admin API keys are not accepted.